**Q: Claude 101 format: video or text?**

Both. Each lesson in Claude 101, Anthropic's introductory course on Claude Academy about the AI assistant Claude, pairs a video with a written lesson. The video brings the concepts to life, and the written lesson lets you continue working through the ideas.

The Orientation lesson shows the pattern: a short welcome video from Anthropic's education team is followed by written points to keep in mind as you start the course. If you're signed in, the lessons have a further element, because you can also work with Claude on the lesson page itself.